**Q: When the claude-md-improver skill suggests an edit to my CLAUDE.md, what form is the suggestion supposed to take?**

The skill, part of Anthropic's CLAUDE.md Management plugin, has update guidelines that present each suggested change in three steps. The first identifies the file and section:

```
File: ./CLAUDE.md
Section: Commands (new section after ## Architecture)
```

The second shows the change as a diff, with added lines marked `+`:

```diff
 ## Architecture
 ...

+## Commands
+
+| Command | Purpose |
+|---|---|
+| `npm run dev` | Dev server with HMR |
+| `npm run build` | Production build |
+| `npm test` | Run test suite |
```

The third explains the reason in a note that begins "Why this helps:". In the guidelines' example, the note says the build commands weren't documented and that adding them saves future sessions from needing to inspect `package.json`.